Two developers in a Claude Enterprise organization use Claude Code in an IDE extension on their machines. One is signed in with a Claude Enterprise account; the other authenticates with a Claude Console Developer API key. The Compliance API does not return the second session, and the same holds for sessions run through Microsoft Foundry, Amazon Bedrock, Claude Models on Google Cloud (Google managed), or another third-party cloud platform. The first is a local session with stable coverage, as terminal and Claude Desktop sessions are, and its `product_surface` product identifier reads `claude_code`.